A startup founder is stuck on a stubborn problem and wonders whether a brief look from someone seasoned beats a long look from someone solid.

Lydia Hallie's July 7, 2026 Claude Code article compares model and effort pairings that way, effort being how much work Claude does. Opus at low effort is like five minutes with an expert deeply experienced in similar problems, who brings patterns and gotchas not found in the codebase but reads the code only quickly. Sonnet at high effort is like giving a really good generalist the whole afternoon to read everything, run things and double-check; it ends up understanding the specific code thoroughly, with less "I've seen exactly this before" recognition. Fable, even at low effort, is the specialist who glances at the problem everyone else is stuck on and spots what no one else would.